Automated sync in Argo CD should be off while you add a forward proxy to a running Claude Enterprise MCP tunnel stack that was deployed with Helm. The change consists of merging values, including the proxy's `HTTPS_PROXY` address, into `values.yaml`. Leave automated sync disabled until you have verified the result. This instruction concerns stacks that are already running.